A compliance lead at a freight-tracking company renews a declaration about a security control in claude.ai, and the save is rejected over a comment. She tries picking a different value, assuming that the renewal itself is the trouble.

That change does not help. The Security posture page in claude.ai refuses these attestation saves on purpose, because saving might delete a comment that is hidden from the person saving. The refusal is the same whether she selects another value or renews with the same value.

Her next step depends on the message. If it says that the page no longer shows the comment for her organization, she contacts her Anthropic account team and does not retry. If it says that a comment couldn't be loaded, she reloads the page and tries again. In both cases she holds off on clearing the attestation, since clearing deletes its comment permanently.